A reviewer is looking at a patch to Anthropic's Rust SDK that alters what happens at run time but touches no function signature. Every check is green, and the author calls the patch safe. The repository's CLAUDE.md (anthropic-sdk-rust) gives the reviewer a different test: "Runtime behavior is the contract." A runtime change that users could depend on is breaking even when no signature changes and no check sees it.

Two related rules tell her what to ask for. With a new feature switched off, nothing may change: the requests, the responses and the errors must be the same as before the feature existed. And if the patch introduces new implicit behavior, something the library now does without being asked, it has to ship with a way to turn that behavior off.